For a homework-help site, a developer wrote a Ruby `while` loop that sends a question to Claude, checks for a function request, runs the arithmetic, appends the result and sends everything again. She is tired of maintaining it.

The auto-looping tool runner in the Anthropic Ruby SDK, which is in beta, automatically executes tools and continues the conversation. She defines the tool as an `Anthropic::BaseTool` subclass with an input schema and a `call` method, passes it to `client.beta.messages.tool_runner`, and uses `each_message` to process each message after Claude responds.

```ruby
class CalculatorInput < Anthropic::BaseModel
  required :lhs, Float
  required :rhs, Float
  required :operator, Anthropic::InputSchema::EnumOf[:+, :-, :*, :/]
end

class Calculator < Anthropic::BaseTool
  doc "i am a calculator and i am good at math"
  input_schema CalculatorInput

  def call(expr)
    expr.lhs.public_send(expr.operator, expr.rhs)
  end
end

tool = Calculator.new

client.beta.messages.tool_runner(
  model: "claude-sonnet-5-6",
  max_tokens: 1024,
  messages: [{role: "user", content: "What's 15 * 7?"}],
  tools: [tool]
).each_message { puts _1.content }
```